**Q: Can I find out how many times the Anthropic Python client retried a call? I'm also seeing mention of a header about retries.**

Those are two related additions. Version 0.33.0 of the Anthropic Python SDK (2024-08-09) added `retries_taken` to the raw response class, so your code can read the number of retries from a raw response object:

```python
print(raw_response.retries_taken)
```

Here `raw_response` is an instance of the raw response class. The header came later: version 0.35.0 (2024-10-04) began sending a retry count header with requests, and the same release allowed that header to be overridden. Reading `retries_taken` needs 0.33.0 or later, and the header behavior needs 0.35.0 or later.